**A 4-5 page report in sell-side style**

Four to five printed pages is the length that a single-company earnings preview aims for, and the instruction behind that limit is "Every sentence must carry weight." Bullet points are preferred over paragraphs wherever they can be used, and no emoji may appear in any part of the document. The voice is that of professional sell-side equity research: direct, analytical and driven by data. These style rules are given to Claude by earnings-preview-single, which is a skill in the partner-built S&P Global plugin in the anthropics/financial-services GitHub repository.